"Can I skip the key for a weekend hackathon?" asks a developer wiring a board-game rules agent to a scratch PostgreSQL database.

Possibly. A self-hosted Claude Managed Agents server with `store.backend: postgres` won't start without `CMA_STORE__CREDENTIALS_ENCRYPTION_KEY` unless `store.allow_unencrypted_credentials` is changed from its default `false`:

```yaml
store:
  backend: postgres
  allow_unencrypted_credentials: true
```

The cost is that, with no key, the server writes credentials to the database in plain text. The setting also doesn't help in four cases, where a key remains necessary:

* The database has had a key at any point.
* The deployment uses Docker Compose.
* `git.allowed_hostnames` is set.
* OAuth credentials are stored without a secret manager.

If her hackathon setup runs on Docker Compose, she falls under the second case, though that install sets the key for her.